While packaging a demo for anthropics/claude-code-playground, an Anthropic staff member finds that it needs a few libraries. She considers listing them in one shared file at the top of the repository so that later demos could reuse them.

CONTRIBUTING.md asks for the opposite: "Keep entries self-contained". An entry is a single contribution that lives in its own folder, and that folder carries the entry's own dependencies, instructions and licensing notes. An entry does not add dependencies, package manifests or tooling at the repository root. Her list of libraries therefore goes inside the demo's folder, next to the instructions for running it and any notes on licensing. The root of the repository gains no manifest or tooling from her change.